An LLM gateway rollout for Claude Code follows the same four steps whichever gateway product is chosen:

1. Deploy the gateway, following its own documentation, and give it the provider credential so it can authenticate the requests it forwards.
2. Issue each developer a gateway credential.
3. Distribute the base URL and a credential.
4. Have each developer check for the configuration in Claude Code, so distribution problems surface before they depend on the gateway.